**Search misses chats from my project**

*I'm in a regular chat in Claude Desktop on third-party (3P) and asked Claude to search for a conversation I had inside a project. It found nothing. I thought stepping outside a project would search everything.*

Outside a project, Claude's search finds only chats and tasks that are in no project. Inside a project, it finds only that project's chats and tasks. Open a chat or task in the project and ask there.

Some sessions are outside the search entirely: scheduled runs, project chats (where Claude starts a thread for each piece of a project's work), and those chats' threads. Claude can't search from them, and the search doesn't find them.